"CLI for the control plane, SDK for the data plane" is the rule for choosing between the Anthropic CLI (`ant`) and the Anthropic SDK. The control plane means relatively static resources such as agents and environments; the data plane means dynamic ones, namely sessions and events. Both tools hit the same Claude API. The rule therefore describes where a call lives, not what either tool is able to do.